Rows, response size and run time are each limited when Claude queries a brand's Subtotal purchase data, and the queries themselves are read-only. Answers are also bounded by team: "Every answer is scoped to your own team's data and access settings." These statements come from the Claude marketplace listing for the plugin Subtotal: For Brands.